Dana is the only lawyer at a growing startup that is about to make its first acquisition. She has no standard list of documents to ask the seller for and no earlier memo of findings to copy.

The corporate-legal plugin in Anthropic's claude-for-legal repository anticipates this. Its cold-start-interview skill tells Claude that when an M&A user has not uploaded a diligence request list or prior issues memo, it should make an offer at the end of the M&A module: "Want me to draft a starter diligence request list and issues-memo skeleton in your format? I'll base them on what you told me about materiality and category structure. You can edit and reuse on the next deal."

The drafts therefore rest on Dana's own interview answers. Like every output of the plugin, they are drafts for attorney review.